**Calling a Bedrock global endpoint from the Anthropic Python or TypeScript SDK**

*Asked by a developer hunting for a setting:* Which client option turns on global routing for Claude on Amazon Bedrock?

**Answer:** You select it in the model ID: add `global.` to the front of the base ID. Global endpoints on `bedrock-runtime` route dynamically for maximum availability. Here is Python with Claude Opus 4.6:

```python
from anthropic import AnthropicBedrock

client = AnthropicBedrock(aws_region="us-west-2")

message = client.messages.create(
    model="global.anthropic.claude-opus-4-6-v1",
    max_tokens=256,
    messages=[{"role": "user", "content": "Hello, world"}],
)
```

TypeScript sets up its client like this and uses the same ID:

```typescript
import AnthropicBedrock from "@anthropic-ai/bedrock-sdk";

const client = new AnthropicBedrock({
  awsRegion: "us-west-2"
});
```

Models numbered 4.6 or lower, Claude Opus 4.6 included, don't support API version `2026-10-21` on Bedrock, which the latest SDK sends by default. Install `"anthropic[bedrock]<2"` for Python or `@anthropic-ai/bedrock-sdk@0` for TypeScript.